While reading old access logs, a site reliability engineer notices requests from late 2025 for a long well-known URL that ends in the same path as her team's Claude.ai connector. She wonders why they were ever made.

A draft deprecation announcement in the anthropics/claude-ai-mcp repository describes the earlier behavior. Before January 8, 2026, when Claude.ai connected to an MCP (Model Context Protocol) server that required OAuth authentication and Protected Resource Metadata (PRM) discovery failed, it tried a fallback called path-aware authorization server metadata discovery. It appended the MCP server's path to `/.well-known/oauth-authorization-server`. For a server at the path `/v1/mcp`, the request went to:

```
/.well-known/oauth-authorization-server/v1/mcp
```

The lookup happened only after PRM discovery had failed. The draft says this fallback has been removed, so requests of that kind from Claude.ai belong to the period before the effective date.